## Worked Example: A Two-Module Bot on Zoom Rivet

A developer wants a Zoom bot that can also look up channels. The rivet-sdk skill in the partner-built Zoom plugin (`anthropics/knowledge-work-plugins`) names this case as an example of combining Zoom Rivet module clients: `ChatbotClient` plus `TeamChatClient`. Its other example, for admin automation, combines `UsersS2SAuthClient` with `MeetingsS2SAuthClient`, and it too is a multi-module app.

With two modules in play, the developer has to think about ports. Each module has a webhook receiver, the part of the client that accepts incoming events, and in Rivet's sample patterns every module runs its own receiver port. The developer therefore assigns one port to `ChatbotClient` and a different port to `TeamChatClient`, following the skill's advice that multi-module apps use unique ports. A server is started with this call, which returns the server handler/address:

```js
await client.start()
```

Next come the event subscriptions in the Zoom Marketplace. The endpoint URL must target each module's receiver port, so the subscription for the chatbot points at the chatbot's port and the one for Team Chat points at the Team Chat port. The endpoint path should include `/zoom/events`.

Suppose the developer had put both clients on the same port by mistake. The skill warns that when multiple modules share one port this way, webhook routing and verification behavior can break in non-obvious ways.